**Claude as a large language model**

Claude is a large language model, a term abbreviated as LLM. Models of this kind learn through pre-training and fine-tuning, and they became possible through algorithmic breakthroughs such as the transformer architecture, vast training datasets, and powerful computing. Claude Academy names Claude as its example of an LLM in the "Generative AI fundamentals" lesson, which covers AI that creates new content.